A research lab's platform engineer, Jonas, is adapting a cleanup script for Google Cloud (Anthropic managed). The script retires vault credentials, and he is trying to work out where his project and workspace should be named.

For the beta Archive a Credential call on Google Cloud (Anthropic managed), both belong in the URL. The request is a `POST` to `claude.googleapis.com`, where the project, the `global` location and the workspace ID come first, followed by `/invoke` and the usual archive path:

```bash
curl https://claude.googleapis.com/v1/projects/$ANTHROPIC_GOOGLE_CLOUD_PROJECT/locations/global/workspaces/$ANTHROPIC_GOOGLE_CLOUD_WORKSPACE_ID/invoke/v1/vaults/$VAULT_ID/credentials/$CREDENTIAL_ID/archive \
    -X POST \
    -H 'Content-Length: 0' \
    -H 'anthropic-version: 2026-10-21' \
    -H 'anthropic-beta: managed-agents-2026-04-01' \
    -H "Authorization: Bearer $(gcloud auth application-default print-access-token)"
```

Jonas supplies four values: the project, the workspace ID, the vault ID and the credential ID. This example sends no `anthropic-workspace-id` header.